Noura Moore deleted a note from her sales agent's memory store, then learned a colleague wanted to look back at that note's history. She assumes the history vanished along with it.

It did not necessarily vanish. On the Claude API (beta), the Delete a Memory endpoint removes the memory but leaves its versions in place. The List Memory Versions endpoint continues to return those versions for as long as they are retained, so that is where Noura should look.

Two limits apply. Retention is counted per version from the time that version was written: each is kept for at least the version retention period after its writing, so older versions are not guaranteed indefinitely. The guarantee also doesn't hold if the memory store itself is deleted. Noura's store still exists, so she lists the versions to see which remain.